Clinical Trial Forecast, Anthropic's Claude Science skill for estimating a trial's probability of success, opens with three phases that gather evidence. Phase 1, Registry, ranks related trials from the records the user provided. Phase 2, Trial cards, writes a fact card for each key trial using a 24-item checklist, and a second agent checks the numbers. Phase 3, Research, answers questions from the user's files and re-derives the key numbers.